A redesign of an agent system can only be judged against a score taken before anything changed. For that reason, Anthropic's single-agent-loop-kit measures the existing multi-agent setup, untouched, before any subagent is folded into the main agent. The instruction that covers this work is the skill's Step 1, called Baseline. It puts the team's own evals first: Claude uses those where they exist and fills in only the gaps, which can amount to building the whole thing when no evals exist.